The sequence of `external_key` events that an endpoint receives from Claude Platform organization webhooks (beta) can have gaps. Either `external_key.failed` or `external_key.recovered` can be missed for a customer-managed encryption key. A missed recovery can leave two `external_key.failed` events back to back, and a missed failure can leave an `external_key.recovered` with no `external_key.failed` before it. A handler has to accept both patterns.